**Code review: the category list for a Claude ticket classifier**

The pull request adds this Python constant as the set of labels that Claude will choose from:

```python
CATEGORIES = ["bug", "security", "compatibility", "account", "order"]
```

**Comment 1: these labels are underdefined.** Claude's routing effectiveness is directly proportional to how well-defined the categories are. Five bare words leave most boundaries unstated.

**Comment 2: consider two levels.** Anthropic's example taxonomy uses twelve user intent categories (labels for what the customer wants), each holding three or four subcategories. Our `"account"` would become account management, covering password resets and billing inquiries. Our `"order"` would become order-related, covering returns and exchanges.

**Comment 3: `"bug"` and `"security"` each hide two intents.** In the example taxonomy, a software bug is a technical issue, whereas bug reports count as feedback. Suspicious activity reports go to security concerns, but urgent security issues go to emergency support.

**Comment 4: `"compatibility"` is a topic that spans three intents.** It shows up under technical issue, under product information, and under integration and API.

This partial rewrite borrows names from the example taxonomy:

```python
CATEGORIES = {
    "Technical issue": ["Software bug", "Compatibility issue", "Performance problem"],
    "Feedback": ["Bug reports"],
    "Security concerns": ["Suspicious activity reports"],
    "Emergency support": ["Urgent security issues"],
    "Product information": ["Product compatibility questions"],
    "Integration and API": ["Third-party compatibility inquiries"],
    "Account management": ["Password reset", "Billing inquiries"],
    "Order-related": ["Returns and exchanges"],
}
```

**Requested change.** Fill in the remaining subcategories that our support team uses, and write a definition for each pair that looks alike before merging.